Sam, a help desk lead, gets a ticket from an engineer who moved to a new computer: her connectors are gone, a tool she had set to **Always allow** lost that setting, and her project has no `.env` file.

Nothing failed. The export zip file from Claude Desktop for Claude for Government leaves out data such as the following:

* **Access:** sign-ins and their tokens, connectors, and tool permissions such as **Always allow**
* **Project details:** a project's description, links, and hidden files such as `.env`
* **Other folders:** folders added to a project or task, apart from their paths

Sam can tell her that these items aren't part of the export. The move is a copy and not a sync, so her data stays on the old computer, and she should keep that computer until she finishes the move.